**Using fast mode without an access request**

An API developer who wants fast mode and does not want to file an access request can get it on Claude Opus 5.5. Anthropic's changelog puts it this way: "You can now use fast mode with Claude Opus 5.5 without asking for access." The request step went away because the research preview ended for that model. Two other models, Claude Opus 5 and Claude Opus 4.8, kept their research preview status for fast mode when Anthropic made this announcement.